To bring a memory that already exists under Terraform management, you need two values: the ID of its memory store and the memory's own ID. Write them as one string with a slash between them, store ID first, and pass it to `terraform import`:

```shell
terraform import anthropic_beta_bedrock_memory.example_beta_bedrock_memory '<memory_store_id>/<memory_id>'
```

This command imports the memory into an `anthropic_beta_bedrock_memory` resource of the Anthropic Terraform provider.